The minimal `Program.cs` for the Anthropic C# SDK is a complete "hello world" for the Claude API that compiles as-is in a standard console project with the `Anthropic` package added. It imports `System`, `Anthropic` and `Anthropic.Models.Messages`, creates an `AnthropicClient`, sends one non-beta request to `claude-opus-5-6` with `MaxTokens` set to 1024, and prints the result.

```csharp
using System;
using Anthropic;
using Anthropic.Models.Messages;

AnthropicClient client = new();

var message = await client.Messages.Create(new MessageCreateParams
{
    Model = "claude-opus-5-6",
    MaxTokens = 1024,
    Messages = [ new UserMessageParam { Content = "Hello, Claude" } ],
});

Console.WriteLine(message);
```